Lucía, a startup's only platform engineer, deployed the Vercel self-hosted sandbox quickstart from `anthropics/claude-quickstarts` without adding any storage. She now sees more than one sandbox appear for the same agent session and worries that the agent's commands are being executed twice.

The extra sandboxes are expected. Without a Vercel KV store attached, every webhook delivery creates a fresh sandbox, since the function has no record of one it could reuse. A second runner, the in-sandbox process that executes the session's tools, does not produce incorrect results: `SessionToolRunner` dedups tool calls, so the quickstart describes a duplicate runner as "wasteful, not wrong." To avoid the waste, Lucía can attach a Vercel KV store with `KV_REST_API_URL` and `KV_REST_API_TOKEN` set, and the function will then reuse a running sandbox for the session.